Fibtec DocuGen, a Claude Code plugin for checking DocuGen credit and the status and delivery facts of documentation sessions, comes with an availability condition. According to its listing in the Claude marketplace, DocuGen is in pilot, and access is by request. Someone who wants to use DocuGen therefore has to ask for access during this pilot stage.